**Q: `client.beta.memory_stores` doesn't exist in my Python SDK. Do I need to enable a header?**

Upgrade the SDK to the latest release. A missing `client.beta.memory_stores` attribute is fixed by the upgrade, and no manual header is needed afterward. Memory stores, the Claude Managed Agents feature that keeps small text documents across sessions, are in public beta under the `agent-memory-2026-07-22` beta header. The SDK sets that header automatically on every `client.beta.memory_stores.*` call, so creating, listing or updating a store works without you passing it. Avoid adding `managed-agents-2026-04-01` to those calls yourself, because a memory store request carrying both headers returns a 400.